Each night a job in a running-coach app "repairs" chats by copying back anything missing from the archive. The next morning, conversations on Claude Sonnet 5.5 that worked yesterday fail, and the reasoning produced most recently is the part rejected.

The missing pieces were `thinking` blocks that the app had removed after a 400 from the Claude API's preserved-thinking check. That check ties each block to the history as it stood when the block was produced. Reasoning generated while a block was absent becomes invalid when the block returns, so the repair job causes the failures.

Two rules fix this. Persist every strip, so that later requests resend the same stripped history and never the refused blocks. Treat a removal as permanent, which means the nightly job must read the strip record and leave those blocks out.